**Summing assistant message `usage` after a crash**

Summing `usage` on assistant messages is the second crash-recovery method in the Claude Agent SDK, used when no earlier result can help. Count each API response once by message ID. In single-shot mode, include all assistant messages; in streaming input mode, include only those after the last result. This yields main-loop input and cache tokens. It does not recover subagent usage, and it can't recover output tokens or USD cost because per-step `output_tokens` is a placeholder. In TypeScript:

```typescript
if (message.type === "assistant" && !message.parent_tool_use_id) {
  const msgId = message.message.id;
  if (!seenIds.has(msgId)) {
    seenIds.add(msgId);
    totalInputTokens += message.message.usage.input_tokens;
  }
}
```